The `middleware` request option in the Anthropic TypeScript SDK lets one call use different auto-resume limits from the rest of the client. `betaAutoResumeMiddleware` resumes turns that stop early, within limits such as `maxResumes`. To change those limits for a single call, pass another instance, for example `betaAutoResumeMiddleware({ maxResumes: 1 })`, in that call's `middleware` request option. The last instance wins. Switching auto-resume off for one call uses a different setting: pass `resumption: { type: 'disabled' }`.